**Q: If my Claude Code session restarts in the middle of a workflow, do I have to kick it off again? And will it redo agents that were already done?**

Claude Code 2.1.353 (December 18, 2026) improved workflows on both counts.

On restarting: in cloud sessions and Remote Control sessions, a workflow can continue by itself after a restart. That ability was announced for those two kinds of session, so don't assume it for others.

On repeated work: a resumed workflow no longer reruns agents that had finished out of order. Before this release, an agent that completed out of order could be run again when the workflow resumed.